**Two concurrent tasks behind a Claude Managed Agents session with custom tools**

A custom tool in Claude Managed Agents is declared on the agent, but its code runs in the developer's application. The Python SDK can handle the execution side through the session tool runner, created with `client.beta.sessions.events.tool_runner(...)`. The runner carries out the custom tool calls that are allowed, delivers each result back to the session, and reconnects. Install the latest SDK before relying on it, because an older runner can run a call that was denied.

Two duties fall outside the runner: it sends no confirmations, and it does not show the agent's messages. An application therefore runs its own event loop alongside it. That loop uses the async client, sends the `user.message` that starts the turn, and answers tool calls that are paused for a decision. The paused calls it answers include `agent.custom_tool_use` events, although executing the tool stays with the runner.

```python
import asyncio  # TaskGroup needs Python 3.11+

from anthropic import AsyncAnthropic, beta_async_tool

@beta_async_tool
async def run_tests(test_path: str) -> str:
    return "All 42 tests passed."

async def main() -> None:
    client = AsyncAnthropic()
    runner = client.beta.sessions.events.tool_runner(session.id, tools=[run_tests], max_idle=None)
    async with asyncio.TaskGroup() as group:
        running = group.create_task(runner.until_done())
        await follow_session(client)
        running.cancel()

asyncio.run(main())
```

Here `session` is a session created earlier, and `follow_session` is the event loop that the developer writes. The runner works as a background task through `runner.until_done()`, while `main` waits on `follow_session`. Once that call returns, the next line cancels the runner. The loop thus decides how long tools are served, and it must keep reconnecting until the turn is over. If it returns early, later custom tool calls find no runner to execute them.